**Q: I'm new to AWS. I set up Claude Code to use Amazon Bedrock and it says `Could not load credentials from any providers`. What should I check first?**

Start with your AWS credentials. When Claude Code is configured for Amazon Bedrock, that message most likely means the AWS command-line tool isn't authenticated in the shell you're working in. Run this to confirm that your AWS credentials are valid:

```bash
aws sts get-caller-identity
```

Use the same shell in which you start Claude Code, since the current shell's authentication is what's in question. If the credentials work in your terminal and the error appears only in the VS Code or JetBrains extension, the IDE process probably didn't inherit your shell environment.